**Claude Desktop's MCP log locations**

Claude Desktop writes its logging about the Model Context Protocol (MCP), the standard that it uses to connect to local servers, to log files in a directory that depends on the operating system:

- macOS: `~/Library/Logs/Claude`
- Windows: `%APPDATA%\Claude\logs`
- Linux: `~/.config/Claude/logs`

Check this directory when a local MCP server, such as the Filesystem Server, does not connect or when its tool calls fail silently.